**Q: I grouped our Claude Tag spend by `claude_tag_user_id`, but the IDs don't match any claude.ai users and the rows add up short. Is the report broken?**

No. On Anthropic's beta Get Cost By Dimension endpoint (`GET /v1/organizations/analytics/cost`), `group.claude_tag_user_id` holds a Slack user ID such as `U0123ABCDEF`, not a claude.ai user ID. It names the member to whom Claude Tag (Claude in Slack) usage is attributed, and it is filled only when `claude_tag_user_id` is in `group_by[]`.

The gap comes from null rows. Usage that isn't Claude Tag is null, and so is Claude Tag usage with no single user behind it, such as `monitoring` and the `proactive` usage Claude initiated. Per-user rows can therefore total less than all Claude Tag spend. This dimension can't be combined with `group_by[]=rbac_group_id` or the `rbac_group_ids[]` filter.